**Can one tool need confirmation while the others run freely?**

*We're building on Claude Managed Agents. I'm happy for the agent to read files unattended, but I'd like a say before shell commands run. Is it only on or off per tool?*

There is more than on or off. In the `agent_toolset_20260401` toolset of Claude Managed Agents (beta), every entry in the `configs` array can set its own `permission_policy`. That policy decides how the tool's calls are treated: they run without confirmation, they require confirmation, or they go to the server, which evaluates each call. So your `bash` and `read` entries can carry different policies.

Spelling depends on the SDK: Java and PHP use `permissionPolicy`, while C# and Go use `PermissionPolicy`.